**Terminal or browser for observing an agent at work**

Real-time observation of a Claude Managed Agents session is possible from either place. In a browser, tool calls and messages stream in at `https://platform.claude.com/workspaces/{workspace}/agents/sessions/{session_id}`, with the API key's workspace filled in for `{workspace}`. That page is the Anthropic Console trace view, available for all sessions. Someone who prefers the terminal gets live events as YAML from the `ant` CLI:

```sh
ant beta:sessions:events stream --session-id "$SID" --format yaml
```